**Q: I assumed "disable parallel tool use" and "disable tool calls" were one feature in the Anthropic TypeScript SDK. We're on 0.30.0, so do we have both?**

They were separate additions, and 0.30.0 includes only the first. The Anthropic TypeScript SDK (`anthropic-sdk-typescript`) added support for disabling parallel tool use in version 0.28.0, released on 2024-10-04. Support for disabling tool calls came nearly five months later, in version 0.39.0 on 2025-02-28.

Your version, 0.30.0 (2024-10-22), falls between those two releases. It came after the support for turning off parallel tool use but before the support for turning off tool calls, so you need 0.39.0 or later for the second one.